The expected answer in an eval is the right answer that you write down for an input before any model runs. In Claude Academy's Meridian example, which extracts a top-risk sentence from a fictional consultancy's project reports, the expected answer is left out of the prompt for the LLM judge, the second model that grades free text. The judge decides from the report itself, so an answer doesn't lose credit just for wording the risk differently from you. Keep the expected answer anyway, since it's your record of the right answer when you grade a sample by hand.